Printing what the agent says during a Claude Managed Agents session takes a filter at two levels in PHP. The outer level selects events by `$event->type`, and the inner level goes through `$event->content` and keeps blocks where `$block->type === 'text'`, outputting `$block->text` for each. Blocks of other types are passed over. The event type to select at the outer level is `agent.message`.

```php
// $event comes from the session event stream
if ($event->type === 'agent.message') {
    foreach ($event->content as $block) {
        if ($block->type === 'text') {
            print($block->text);
        }
    }
}
```